**Strange one: deleting a credential from a Claude Tag Bundle worked, but editing the same Bundle's instructions failed. It's attached to our whole Enterprise Grid. Bug?**

That's expected behavior. An attachment to an Enterprise Grid as a whole is unsupported in the Claude Tag API (beta, Claude Enterprise organizations only), as is one to a project. On such a Bundle, deleting credentials is the single content change the API permits. Everything else, including edits to instructions, repositories, plugins, and domain entries, returns `400` with `bundle_attachment_not_supported`.

The attachments that keep a Bundle editable are channels, group direct messages, workspaces, and your Slack defaults, and a channel rule doesn't interfere. Most others are unsupported. Make the instruction edit in claude.ai instead.